# Retrospective: adding a customer-managed key after launch on Claude Platform

**Background.** Our team runs three Claude Platform workspaces and holds an encryption key in AWS KMS. Used as a customer-managed key (CMEK), it is the key Anthropic encrypts a workspace's data with. Google Cloud KMS and Azure Key Vault are the other supported services. Control stays with us: within about an hour of our disabling it, Anthropic can no longer decrypt the data it protects.

**What went wrong, first part.** We saved the key on one workspace and marked the whole project done. Attachment is per workspace, so the other two had no key. For each of them, an Organization Admin had to open the Data retention page (platform.claude.com/data-controls/retention), choose the workspace at the top, select the key under **Encryption key**, and save.

**What went wrong, second part.** All three workspaces were already serving requests, yet our status update called the key effective the moment it was saved. On a workspace with live traffic, a key can need up to a day to take effect. Attaching before the first request is the advised order.

**What we had to correct in our plans.** Our roadmap assumed we could later point these workspaces at a different key. Claude Platform allows neither detaching nor swapping an attached key. Rotating the key material within the same key is supported, and a different key calls for a new workspace.

**Actions.**

1. Attach the key to every new workspace before routing traffic to it.
2. Track attachment workspace by workspace.
3. Note in the on-call guide that once the key is in effect, revoking or disabling it makes requests start failing up to an hour later.